Content requirements come before construction when Claude prepares tiered lesson materials for a teacher. Two reference files are read in a fixed order: the complete list of hard requirements for what each document contains, then the file that precedes writing `differentiation.json`. In Anthropic's `k12-lesson-differentiation` skill, from the anthropics/k12-teacher-skills repository, these are `references/output.md`, read in full, followed by `references/differentiation-json.md`.